A landscape-design firm's developer has a script that lists organization events, and the partners now want it to show which projects and files staff have created with Claude. The script authenticates with a credential beginning `sk-ant-admin01-`.

That credential is a Console Admin API key. Within the Compliance API it reaches only the Activity Feed and Safety Cases, so it cannot fetch content. Chats, files, projects, sessions (in apps such as Cowork and Claude Code), users, organization metadata and organization settings require a Compliance Access Key, which begins `sk-ant-api01-`.

Only organizations in a Claude Enterprise tenant can get one. If the firm is in such a tenant, a primary owner or organization owner creates the key on the API settings page in claude.ai (**API** under **Organization settings**). A standalone Claude Console organization has no access to this key type.